**Q: comment.py in Anthropic's docx skill: unpacked folder or the .docx itself? Which one?**

That depends on whether `word/document.xml` is also being edited. The `scripts/comment.py` helper in the docx skill of the anthropics/skills repository has two modes. Directory mode runs against a folder into which the `.docx` archive has already been unpacked. The `.docx`-direct mode takes the Word file itself.

The skill tells Claude to pick directory mode when it will also edit `document.xml`, for example to place the markers that anchor a comment to text, because this saves an unzip/rezip cycle. In other cases it uses `.docx`-direct mode.

```bash
# Directory mode
python scripts/comment.py unpacked/ "Fees & expenses cap is too low"

# .docx-direct mode
python scripts/comment.py contract.docx "This cap is too low" -o annotated.docx
```